Before a launch, a search-team developer wants to know how her MCP tool copes with many simultaneous requests. She already has an open connection to it.

Adding `--load` to `tools/call` in `mcpdo`, the experimental MCP Inspector connection client, runs the one-shot CLI's load mode over that connection. Flags, defaults, thresholds and summary fields are identical. This keeps 20 calls in flight for 30 seconds:

```bash
mcpdo @my-server tools/call search query:=mcp --load --load-concurrency 20 --load-duration 30
```

Two behaviors matter. The run executes inside `mcpdod`, the background daemon holding the connections, so any later command on the same connection waits for it to end. Pressing Ctrl+C cancels the calls in flight and prints no summary, so she should let the run finish if she wants the numbers.